The 2026 State of AI Agents Report asked in which functional areas respondents expected AI agents to have the biggest impact over the next 12 months. Software development (57%) and customer service (55%) led, with marketing and sales (46%) and supply chain, logistics and operations (44%) close behind. Company size mattered for software development: only 41% of startups and small and medium-sized businesses (SMBs) named it, versus 60% of mid-market companies and 61% of enterprises.